The manager-report skill is one of the skills in the partner-built Common Room plugin, which is kept in Anthropic's knowledge-work-plugins repository on GitHub. It helps a sales manager see how their team uses Common Room through a weekly or monthly team snapshot, 1:1 prep for one rep, coaching flags, the plays the team worked, and trends. Any list in a report can be turned into a segment, and admins can use the skill to report across teams. For pipeline, meetings or revenue tied to that activity, the skill directs users to roi-attribution.